**Decision guide: how closely to supervise a Claude Cowork task**

Once Claude is working on a task in Claude Cowork, within the Claude desktop app, you choose how involved to be.

**If you want to follow the work,** watch it. Claude surfaces its reasoning and walks through each step. For complex work it may start multiple sub-agents, additional agents that run in parallel.

**If the direction looks wrong,** jump in mid-task and course-correct.

**If you have other things to do,** step away. Watching is optional.

**If one chat needs different permissions,** adjust the permissions model for that chat. It can also be adjusted in your settings.

**If you are considering "Act without asking" mode,** know its limit. Anthropic's Claude Cowork product guide says that Claude Cowork still asks for confirmation in this mode before sensitive actions like downloads, deletions, and sharing changes.

**If the task could involve a sensitive step,** two safeguards named in the product guide are relevant. Deleting files requires your permission. Claude also has strong guidance to require explicit confirmation when it solves captchas, makes purchases or engages in financial transactions, handles sensitive data, deletes files, or modifies system files.

**If you want to see the context attached to a project,** open the Customize panel in Claude desktop. Folder instructions live there and add project-specific context whenever you select a local folder. Claude can update them on its own during a session as it learns more about how you work.